**One of our connectors is supposed to show an interactive panel, but users get an error in the conversation instead. We locked the app down pretty hard. What did we break?**

That panel is an MCP App, an interactive widget that some connectors return and that Claude Desktop on 3P renders where a plain-text tool result would otherwise appear. Every such widget loads in a sandboxed iframe on `*.claudemcpcontent.com`.

Look at `disableNonessentialServices` first. When it is `true`, `*.claudemcpcontent.com` is blocked and the conversation displays an error rather than the widget. Leave the key unset or set it to `false`. Then confirm that your perimeter firewall allows the widget hosts in Anthropic's firewall rules for the app.